# Code review: a model migration for a Managed Agents service

A pull request moves a Claude Managed Agents (beta) agent to `claude-opus-5-6`. According to its description, the agent is defined in a file managed with `ant apply`, has a `multiagent` block of type `coordinator`, and consults an advisor, which is a second model. The service logs the advisor's advice and also overrides the model when it creates sessions.

**Comment 1: the update bypasses the file.** The PR runs a one-off script against the API. Since `ant apply` manages this agent, an update from elsewhere makes the next `ant apply` refuse to run. Please put the new `model` object in the agent's file.

**Comment 2: the partial block resets settings.** To change the advisor's model, the PR sends only `type` and `advisor`. That form suits the `multiagent_20261001` type, where the agent retains the rest of the block. For `coordinator`, every omitted setting falls to its default, so send the whole block as retrieved and alter the advisor's model within it.

**Comment 3: the advice log may lose its content.** With some advisor models the client gets a placeholder even though the agent reads the advice in full, and a new agent model might pair only with such an advisor. As our logging reads the advice, check how consultations work before either model changes.

**Comment 4: the session override is untouched.** The session-creation code still names the old model. It needs the new model and its settings too. Once the old model is retired, a request that sets it in an override returns a 400 error.